Financial data can reach Claude either automatically or by hand. The automatic route requires connecting MCP (Model Context Protocol) servers for an ERP system and a data warehouse, listed under `mcpServers` in the plugin directory's `.mcp.json` file. The manual route, for anyone lacking those connections, is pasting data or uploading files. Both are options in the Finance & Accounting plugin from Anthropic, whose README says the plugin performs best when linked to financial data sources over MCP.